A developer building a product-photo checker for an online shop wants to control what the server does to a picture before the model sees it. He also wonders whether his code's habit of sending an empty settings object changes anything.

In the Claude Messages API, `ImageTransformationsParam` configures the transformations the server applies to an image before the model observes it. Each key names a condition the server transforms images for, and the key's value selects the transformation applied. Omitted keys keep their default behavior, so he only needs to set the conditions he wants to change. As for the empty case, an empty object is equivalent to omitting the field, so sending `{}` leaves every condition at its default.